Out of the box, the tips that rotate in Claude Code's spinner during a turn are all built in. A team that wants a reminder such as "Run /review before opening a PR" in that rotation can add it, and can also swap out the built-in tips entirely. One settings object handles both: `spinnerTipsOverride`. List entries in `tips`, point to a file with `tipsFile`, change the prefix with `label`, or hide the built-in set with `excludeDefault`; every field is optional. Using `tipsFile` or `label` requires v2.1.247 or later, and `spinnerTipsEnabled: false` hides all tips.